Before a quarterly review, finance partner Oksana is asked two questions about a project built on the Claude API: how heavily it has been used, and what it has cost. So far she has been emailing engineers for screenshots.

The Claude Console has a page for each question. The project runs in a Workspace, a space within a Console organization that separates API resources by use case. Workspace usage is viewed on the Usage page at platform.claude.com/usage, and Workspace costs are viewed on the Cost page at platform.claude.com/cost.

Oksana holds the Organization Billing role, which automatically grants the ability to see cost, usage and limit values for all Workspaces. She can open both pages herself instead of asking engineers for the numbers.